Silas Alberti is SVP of Research at Cognition, the company behind the AI software engineer Devin. His team trains and tests the models that power Devin. According to a claude.com article dated July 10, 2026, Alberti has tested nearly every Claude model inside Devin, and Claude Fable 5 was the first of them he would trust to leave running overnight.